**What a finished gene expression analysis can deliver**

For a sense of the outputs of a differential expression analysis, consider one set of five. A heatmap showed the top 50 genes from each group, and a pathway enrichment comparison set the two groups against each other. Gene statistics appeared in a detailed summary, complete pathway details in a full pathway analysis, and summary statistics in a pathway summary table. Claude created these files when comparing adult and pediatric liver in the genomic data analysis example on Claude Academy.